Enterprise Frontier Safeguards (EFS) for customers begins with a one-time setup of your organization, made of three tasks. You accept the terms, you connect your bucket (the storage that receives safety data when you are the holder), and you create your workspaces. A platform, meaning a company that serves Claude to its own customers, does this a single time. The offering is in beta and requires Anthropic's approval.